**Our Managed Agents backend is serverless and wakes up only on webhooks. Some tool calls in async tools sessions never reach us. Is delivery broken?**

Probably not. In a Claude Managed Agents session with async tools (a beta setting that lets the agent continue while tool calls run), the session stays `running` as long as other work continues. A webhook for a given call might therefore never come, and neither might an idle event.

You have two ways to find those calls. One is to keep an event stream open and act on each tool call's event as it arrives. The other is to list session events yourself and to include sessions whose status is `running`, not only the idle ones. Waiting for a webhook alone is a habit from sessions without async tools.